Monday's test score was 82 and Thursday's was 71, with no code change in between. The app is a public library's Claude-powered reading advisor, and it looks up titles in a catalog search index that staff update daily.

An eval (test inputs, a runner and a grader) is only reproducible if live external state is pinned down. When a flow depends on a database, a search index or a customer's private documents, the eval needs fixtures, meaning prepared fixed data, or a test instance of the dependency.

This dependency should be identified at the very start of building the eval, because whether fixtures or a test instance exist shapes everything downstream in the design. The library's developer asks that question now: is there a test copy of the catalog index, or must a fixed set of records be prepared for the runner?